To estimate how much text her horoscope newsletter tool pushes through Claude, Hana splits each prompt and reply on spaces and counts the words. The Claude Messages API already reports token counts with its response.

The `usage` object holds two numbers: `usage.input_tokens` for the request and `usage.output_tokens` for the reply. Alongside it are three fields about how the reply stopped: `stop_reason`, `stop_sequence` and `stop_details`. In the Claude Platform quickstart's example call to `claude-opus-5-6`, this part of the JSON reads:

```json
"stop_reason": "end_turn",
"stop_sequence": null,
"stop_details": null,
"usage": {
  "input_tokens": 21,
  "output_tokens": 305
}
```

There, `stop_reason` is `"end_turn"`, while the other two stop fields are present with the value `null`. Hana can drop her word counter, record the two `usage` numbers per newsletter, and have her parser accept `null` in `stop_sequence` and `stop_details`.